Farah supports a TypeScript booking app that talks to Claude through Amazon Bedrock. She has two annoyances. The team wraps the client in home-made functions to run shared logic around each call, and when AWS credentials are looked up, the logger she gave the client isn't involved.

Both have matching releases in `@anthropic-ai/bedrock-sdk`, Anthropic's TypeScript Bedrock SDK. Version 0.30.0 (2026-06-05) added client support for middleware, the usual name for code that plugs into a client's handling of requests. Version 0.32.0 (2026-06-30) began passing the client logger to the AWS credential provider chain, the mechanism that looks for AWS credentials.

For middleware alone, Farah needs 0.30.0 or later. To have her client logger handed to the credential provider chain as well, she should upgrade to 0.32.0 or later.